`CLAUDE_CODE_DISABLE_ALTERNATE_SCREEN`, set to `1`, makes Claude Code drop fullscreen rendering and use its classic main-screen renderer. The conversation then stays in the terminal's native scrollback, where `Cmd+f` and tmux copy mode behave as they normally do. This environment variable wins over both `CLAUDE_CODE_NO_FLICKER` and the `tui` setting. Typing `/tui default` is another way to make the switch. One exception applies: background sessions opened from agent view ignore the variable and always render fullscreen.

```bash
export CLAUDE_CODE_DISABLE_ALTERNATE_SCREEN=1
claude
```